A contractor building a landscaping-estimate bot took the setup file from a shared drive instead of the Claude Console. Now the connection test fails with "Anthropic could not assume the verify role", though the roles don't have fixed names like `anthropic-efs-ingest`.

For customer-owned storage on Amazon S3 under Enterprise Frontier Safeguards (EFS, in beta), a copy of the file from anywhere else can create roles with other names, which **Test setup** can't find. Delete the storage destination, connect a new one with a new bucket name, and use the file from the **Connect storage** dialog.

The same round of checks applies if the bucket has passed the test before. Confirm that the AWS setup completed with the dialog's file or values, and that the AWS account ID and region you entered are where you deployed. Changing either one means deleting the storage destination and connecting a new one.